**After scaling out the Claude apps gateway, the logs say `sorry, too many clients already`. Is that the gateway turning developers away?**

That message comes from PostgreSQL, and the clients it refers to are database connections. Your Claude apps gateway replicas are asking for more connections than the database has left for the gateway, and PostgreSQL refuses the extra ones. The message `remaining connection slots are reserved` has the same cause.

Either one can appear in two places: inside the `postgres connection closed` warnings of replicas that are already running, or in the boot log of a new replica. Fix it by sizing the connection pool so that the total across all replicas fits what the database has available.